**Q: What happens with srt on Linux when a missing `denyWrite` path is in a directory I can't write to?**

That depends on who can lift the refusal. Anthropic Sandbox Runtime (srt) normally blocks an absent path with an empty mount point. If the refusal isn't yours to lift (another user's directory you may not write, a read-only file system, an immutable directory), it makes none: the sandboxed command cannot create the path either, so the deny holds without a mount. Should the owner, an administrator or a remount lift the refusal while a command runs, that command can create the path; the next one gets its mount point. Your own directory closed only by its mode keeps its mount point, since the command could open it with `chmod`.